**Why many Bedrock customers cannot turn on CVP yet**

Human review of automated safety flags is not yet supported on Amazon Bedrock. Because Anthropic's program for verified security professionals requires that review by default, eligibility on Bedrock is currently narrow. An organization qualifies only with a data retention exemption for Claude Mythos or Claude Fable models that extends to the program, and its account team is the contact for confirming this. Anthropic is working to bring the Cyber Verification Program to more Bedrock customers.